**"Instance cannot be destroyed." and the `organization_id` mismatch**

"Instance cannot be destroyed." and "organization_id differs from the value that Terraform's state keeps" are two messages you may see from the Terraform apply for a Google Cloud bucket used as customer-owned storage in Enterprise Frontier Safeguards (beta) on Claude Platform. Both have one fix: pass the values you used in the first apply. There is an exception. If that first apply had the wrong `organization_id`, leave everything unchanged and contact your Anthropic account team.